**Q: I'm moving Claude Code Action over to Workload Identity Federation, and I figured I'd leave `anthropic_api_key` in the step as a fallback. Federation gets tried first, doesn't it?**

The order is the reverse. In Claude Code Action, a static credential takes precedence, so if `anthropic_api_key` or `claude_code_oauth_token` is set alongside the federation inputs, federation will not be used. The action would keep authenticating with the static credential instead of exchanging the workflow's GitHub OIDC token for a short-lived Anthropic access token.

Remove both static inputs from the step and keep the federation ones: `anthropic_federation_rule_id`, `anthropic_organization_id`, `anthropic_service_account_id` and, where needed, `anthropic_workspace_id`.